**Prerequisites for "Introduction to Model Context Protocol"**

The Claude Academy course "Introduction to Model Context Protocol", which teaches building MCP servers and clients with the Python SDK, expects four things of a learner before starting:

- basic Python programming experience
- an understanding of async/await patterns
- familiarity with API concepts
- an Anthropic API key, used for the chat application that the learner runs in later lessons